**Speaking to Claude while working in Cowork or Claude Code**

Users of Claude Cowork and Claude Code can enter prompts by speaking, since both offer dictation, which turns speech into text. They cannot hold a two-way spoken conversation there. A person who starts such a conversation elsewhere and asks about projects or skills set up in Cowork will find that these cannot be referenced. The missing feature is Claude voice mode (beta), which is not available in either product.